Account emails from Claude, such as data export codes, continue to go to a user's old address after a Google Workspace email domain change in which the user stays on an existing Claude account through SSO. So when the admin of an organization without directory sync (SCIM) changes people's primary emails to the new domain, the old addresses shouldn't be removed. They are kept in Google Workspace as aliases.